`/product-legal:launch-review` is the command that the privacy-legal use-case-triage skill has Claude recommend when the activity under triage is a new product feature or launch. The suggestion is to loop in product counsel, and the skill states that the launch review will detect the privacy component and route to the privacy-legal plugin. This is one of two cross-plugin handoffs, the other being AI governance. The skill, from Anthropic's claude-for-legal repository, says: "Only flag handoffs that are actually relevant. Don't append both as boilerplate."